**Does a model gateway's format affect web access?**

It does. If your self-hosted Claude Managed Agents server sends model calls through your own gateway, agents can use web tools only when the gateway's format is `anthropic-messages`. Any other format puts you in the same position as `bedrock`: agents run with neither tool, no error is returned, and their definitions still name the tools. Once web tools are turned on, the `anthropic-messages` format matches `anthropic` and `foundry` in offering both `web_search` and `web_fetch`, while `vertex` supports `web_search` alone.